**I was taught that a 404 on a known ID means deleted. Are there Claude Compliance API cases where I was simply too early or too late?**

There is one of each. Too early: a remote session, meaning one that runs in the cloud, has no transcript while it is `pending` and still being provisioned. Its messages endpoint returns 404 until the session starts.

Too late: a file in the new projects experience usually returns 404 when you request it by an ID from before its last save, even though the file remains. In that case the stale thing is the ID you stored. Neither response indicates a deletion, so do not record the session or the file as removed.